**Can I rewrite a tool's description halfway through a Claude API conversation without touching the tools array?**

Yes, with the beta header `inline-tools-2026-09-15` on a model that supports mid-conversation tool changes, such as Claude Opus 5.6 (Claude Sonnet 5 does not). Append a `system` message to `messages[]` containing a `tool_addition` block, and give it the whole new definition wrapped as a `tool_definition`. In Python:

```python
{"role": "system", "content": [
    {"type": "tool_addition", "tool": {
        "type": "tool_definition",
        "definition": {
            "name": "get_weather",
            "description": "Get current weather. Call this when the user asks about conditions today.",
            "input_schema": {"type": "object", "properties": {"city": {"type": "string"}}},
        },
    }},
]}
```

From that message onward, the new definition replaces the earlier one named `get_weather`. Keep sending `tools[]` exactly as you first sent it.